**Q: Walk me through the control flow in programmatic tool calling. The script hits a tool call mid-run. Then what?**

In programmatic tool calling (PTC) on the Claude API, Claude writes a script that invokes tools as functions and runs in the code execution container. At a tool call, three things happen:

1. The container pauses.
2. The call is executed, either client-side by your harness (your tool-handling code) or server-side on Anthropic infrastructure.
3. The result returns to the running code.

The third step is the difference from standard tool use, where the result would land in Claude's context. Under PTC it goes to the script, which carries on processing, and Claude receives only the script's final output.